Porting a pet-adoption site's listing writer from Python to TypeScript, a developer carried over `base_url` letter for letter, then wondered whether TypeScript spells it the same way. The goal was to keep the standard Anthropic SDK client and steer it to Claude in Amazon Bedrock with a bearer token.

TypeScript calls the option `baseURL`. Every language takes the same value, `https://bedrock-mantle.{region}.api.aws/anthropic`, where `{region}` is an AWS region such as `us-east-1`, but the spelling varies:

| Language | Base URL option |
| --- | --- |
| Python, Ruby | `base_url` |
| TypeScript | `baseURL` |
| PHP | `baseUrl` |
| C# | `BaseUrl` |
| Go | `option.WithBaseURL()` |
| Java | `.baseUrl()` |
| Rust | `.base_url()` |

PHP's `baseUrl` and TypeScript's `baseURL` differ only in capitalization. Reaching `bedrock-mantle` this way works with bearer tokens alone. SigV4, which is AWS request signing, calls for the Bedrock Mantle client, `AnthropicBedrockMantle` in TypeScript.